Guessing a company's brand colors is off limits when building its profile: a web search for the real colors has to happen before any slide is created. Other formatting requirements include honoring brand guidelines when they are provided, using the same fonts in tables as elsewhere, and writing left-aligned titles in title case instead of ALL CAPS. Claude receives these instructions from fsi-strip-profile, Anthropic's strip profile skill in the GitHub repository anthropics/financial-services.